Removing and re-adding Claude's Microsoft 365 connector usually preserves a Team or Enterprise organization's original install date, so it usually won't make an older organization count as new. The date matters because organizations whose first install came after November 9, 2026 can treat the 11 email-sending, calendar, automatic-reply, and Teams messaging tools like any other write tool. Their admins pick Blocked, Always ask (formerly called Needs approval), or Always allow for each one. Apart from HIPAA-enabled organizations, these newer installs are exempt from the Always allow limit, which otherwise makes users approve each use.